**Seeing tags without a read request**

Removing one tag from a project that carries five gives the caller back all of the tags the project has, and setting a tag does the same. Since the Claude Admin API's beta project tag feature answers these requests with the complete set, an Admin API key limited to the `write:project_tags` scope still learns a project's tags.